`fallbacks` is not accepted by the Claude Batches API. The parameter, a beta feature, normally tells the Claude API to re-run a request on a fallback model when a model such as Claude Fable 5.2 (`claude-fable-5-2`) declines on policy grounds. Because the Batches API rejects it, batch requests have no server-side refusal fallback. The advice to include `fallbacks` by default in `claude-fable-5-2` code therefore does not extend to requests submitted in a batch.